**`agent.py` and `build_options()` in the guided demo**

`agent.py` is the entry point of the guided demo in Anthropic's Agent SDK workshop (`anthropics/agent-sdk-workshop`), where one agent prepares a company briefing over four runs. Inside this Python file is the function `build_options()`, which is the core lesson of the demo. The learner is meant to read it and leave it unchanged. All edits in the demo go into `config.py`, which holds the three boolean switches.